At a small agency, Dev drafts Facebook posts for a dental clinic, but the clinic's office manager is the one who checks and publishes them. Dev needs to pass along each post in its exact final form so that the manager has something definite to review. The `facebook-post-approval-packet` skill is built for this handoff. It is one of 12 Agent Skills in Facebook Posts Skills - Automations.app, a plugin listed in the Claude marketplace. According to its listing, the skill prepares an exact organic Facebook Page post handoff that a human can review and publish in their authorized composer. Publishing therefore stays with the office manager. The skill applies to organic Page posts only and is not for Ads, Reels or publishing, so Dev would use it to prepare the packet and let the manager post it.